**Q: Our WPF app still targets .NET Framework. I assume the Dx Reporting plugin's WPF skill is for modern .NET only?**

That assumption is mistaken. The `devexpress-reports-wpf` skill in the Dx Reporting plugin for Claude covers DevExpress WPF Reporting on both .NET and .NET Framework, so a .NET Framework application is in scope. The Claude marketplace listing describes tasks for which the skill is meant, including embedding `DocumentPreviewControl` in a WPF window and using `PrintHelper` for quick previews. If you want a preview placed inside one of your own windows, the first of those is the relevant task, and the second applies when a quick preview is enough.